**Will a short `timeout` cut off a big file download halfway?**

*Our client in the Anthropic TypeScript SDK has a 30-second `timeout`, and some downloads take longer than that. Should I worry?*

A download that has begun is safe from that setting. For file downloads and streaming requests, `timeout` limits only the wait for the response headers. Once a stream has started, `timeout` never ends it.

Check your non-streaming calls instead. For those, the Claude API sends headers only when the response is complete, so the 30 seconds must cover all the time Claude spends responding. Reading the response body counts against the limit too. One client-wide number therefore means "wait for headers" for streams and downloads, and "finish everything" for a non-streaming `client.messages.create()` call.